**Q: We sell a product that customers deploy on whichever platform they already use for Claude. Which way of filtering web domains reaches all of them?**

The Messages API. It is the only API whose web domain restrictions are listed on all five platforms:

- Claude API
- Claude Platform on AWS
- Claude Models on Google Cloud (Anthropic managed)
- Claude Models on Google Cloud (Google managed)
- Microsoft Foundry

Its status is Available on every one, for all models. You set `allowed_domains` or `blocked_domains` on the `web_search` or `web_fetch` tool in the request.

Managed Agents covers less ground: it is listed on just the first three platforms above, in Beta, and requires the `managed-agents-2026-04-01` header.